**A convenient file path that gets rejected**

While wiring a plant-identification app on EKS to the Claude API, a developer spots `AWS_WEB_IDENTITY_TOKEN_FILE` in the pod's environment and uses that file to sign in. Every attempt fails.

That file holds the token injected by IAM roles for service accounts (IRSA). Its `aud` is `sts.amazonaws.com`, and it exists for AWS API calls. It must not be reused for Workload Identity Federation (WIF), the exchange of an identity token for an Anthropic token. An `aud` that doesn't match the federation rule is the most common EKS-side cause of a failed exchange.

Project a second, dedicated token in the Pod spec:

```yaml
volumes:
  - name: anthropic-token
    projected:
      sources:
        - serviceAccountToken:
            audience: https://api.anthropic.com
            expirationSeconds: 600
            path: token
```

Mount the volume at `/var/run/secrets/anthropic.com` and set `ANTHROPIC_IDENTITY_TOKEN_FILE` to `/var/run/secrets/anthropic.com/token`. The rule's `audience` is then the same `https://api.anthropic.com`.